**Will the script find `gcloud` when the app opens from the Dock?**

Chiara's token script calls `gcloud`, and it works in her terminal. The marketing researchers she supports open Claude Desktop on 3P from the Dock, however, and each installed the tool differently. She has started writing code that searches several folders for it.

That search is generally unnecessary for a credential helper, the executable that Claude Desktop on 3P runs to obtain an inference token. The helper runs with a `PATH` that includes the user's login-shell `PATH` and standard install locations, in addition to the app's launch environment. A script can therefore invoke tools such as `aws` or `gcloud` by name, even when the app was launched from the Dock or Finder rather than a terminal.

Data files are a different matter: the helper should use the full path of each file that it reads or writes.